**Claude asked me to approve a web search in Claude Desktop, and the wording wasn't what I typed. We're on Claude for Government. Is something broken?**

Nothing is broken; that is the default behavior. Claude for Government has a setting called **Require approval for each search**, and it is on by default, so each query waits for your approval before it is sent. Claude also transforms the query into a generic, de-identified search request, which is why the wording differs from your message. What you see on screen is the exact text of that request, so you can read what would go to the search provider before you approve it.